**OpenArt's four capabilities compared**

The Claude Marketplace listing for OpenArt, an AI video agent powered by Claude, groups what users can do under four headings. Each addresses a different need.

| Heading | What it covers | Need it addresses |
|---|---|---|
| Produce end to end | Director mode, from idea to final cut | Making a complete piece |
| Start fast, scale fast | Ready-made presets, then variants | Beginning quickly and reusing what works |
| Use the leading models | Image, video, audio and 3D models | Reaching several kinds of model in one workspace |
| Roll out across your company | Brand assets, SSO (single sign-on), admin controls, shared credits | Managing company-wide use in one place |

The first two headings concern production. Director mode is the route for taking a project all the way through, and the listing says it creates ads, brand films, series, social content and product launch videos while keeping characters, products and brand details consistent. Presets offer a prepared starting point, and a result that works can then be turned into variants for new products, formats, audiences and languages.

Under the third heading, the subject is the tools behind the output. OpenArt's listing describes its image, video, audio and 3D models as cutting-edge and places them all in a single workspace.

Administration is the subject of the fourth heading. Besides the central management of brand assets, SSO, admin controls and shared credits, a company can choose to add hands-on support from OpenArt's creative studio.